**Converting between Ensembl IDs and gene symbols before DestVI**

Converting gene names from Ensembl IDs to symbols, or from symbols to Ensembl IDs, is the fix when a single-cell reference and a spatial transcriptomics dataset name their genes differently. The mismatch shows up as a small result from the intersection step that precedes DestVI deconvolution (estimating cell type proportions per spot):

```python
common_genes = adata_ref.var_names.intersection(adata_spatial.var_names)
```

Here `adata_ref` holds the single-cell data and `adata_spatial` the spatial data. The scvi-tools skill in Anthropic's bio-research plugin records this problem, in its spatial deconvolution reference, under the name "Few common genes".